Industry-specific jargon, a regional regulation, and a change made within the past year have something in common: an AI model's training data is likely to cover them thinly or not at all. The same weakness applies to any topic that is rare, niche, local, contested, or dated after the model's knowledge cutoff, the point where its knowledge stops. Claude Academy groups these topics under the name limitation zone in its AI Capabilities and Limitations course.